**Runbook for the infrastructure team: TLS and plugin versions after December 18, 2026**

Two announcements from December 18, 2026 touch systems that application developers seldom own: the network path to Anthropic and the tooling that tracks plugins.

**Part 1: TLS certificates**

Anthropic announced that the TLS certificates for the Claude API, the Claude Console, and claude.ai were changing to P-384 keys. Most clients need no changes, so the work is to find the exceptions.

1. List every client and every proxy that connects to any of the three services.
2. Flag those that use TLS 1.2 without P-384.
3. On each flagged system, enable TLS 1.3 or enable P-384 now. TLS 1.3 is the recommended option, and the Claude API will require it in the future, so a system that stays on TLS 1.2 with P-384 will need another change later.
4. Wherever Anthropic's certificates are pinned, check the pins.

**Part 2: organization-owned plugins synced from Git**

The same day began a gradual rollout that changed how an update reaches members. A Git-synced update to an organization-owned plugin can now wait for its content scan, and members keep the version they already have in the meantime. The served version, meaning the one members get, may be older than the newest version.

1. Search Plugins API code for logic that picks the newest version and reports it as served.
2. Update that logic.
3. Make the update even if the organization has seen no difference yet, since the change reaches organizations gradually.